A tool function's docstring in FastMCP, the MCP Python SDK's high-level framework, automatically becomes that tool's 'description' field. The example in the Python guide of Anthropic's mcp-builder skill describes the operation, lists each validated parameter with its type under Args, and gives the return value under Returns:

```python
async def service_tool_name(params: ServiceToolInput) -> str:
    '''Tool description automatically becomes the 'description' field.

    This tool performs a specific operation on the service. It validates all inputs
    using the ServiceToolInput Pydantic model before processing.

    Args:
        params (ServiceToolInput): Validated input parameters containing:
            - param1 (str): First parameter description
            - param2 (Optional[int]): Optional parameter with default
            - tags (Optional[List[str]]): List of tags

    Returns:
        str: JSON-formatted response containing operation results
    '''
```